**Q: Can my Claude Code statusline script show how much of my Claude.ai rate limit I've used?**

Yes, starting with Claude Code 2.1.80. That release added a `rate_limits` field to statusline scripts, meant for displaying Claude.ai rate limit usage. Two windows are covered, one of 5 hours and one of 7 days, and the field carries the values `used_percentage` and `resets_at`. A script that prints `used_percentage` alongside `resets_at` can therefore put both the short window and the week-long window on the status line, so you can watch your usage while you work in the terminal.